`ant beta:bedrock:sessions connect` is a beta command of the Anthropic CLI (`ant`) that arrived in version 2.15.0, released 2026-12-01. It attached to a session on Amazon Bedrock and offered the same flags and views as `ant beta:sessions connect`. That release also added support for Claude Managed Agents on Amazon Bedrock. Like the other `beta:bedrock:*` commands, it required a Bedrock region, given with `--bedrock-region` or the `ANTHROPIC_BEDROCK_REGION` environment variable.